A plugin check that silently stops firing, with no error to point at it, can come from comparing against a hyphenated string such as `credential-exposure`. Release 2.20.0 of Anthropic's `ant` command-line tool, dated 2026-12-14, switched these values to underscores and made them an enum. The affected field is `content_scan.reason`, and comparisons need the snake_case spelling, as in this shell test where `$reason` holds the field's value:

```sh
if [ "$reason" = "credential_exposure" ]; then
  echo "credential exposure reported"
fi
```